The lift in pass rate from re-running failures at higher effort (a low-effort first pass, with failed tasks repeated at a higher level) is small and is not the reason to adopt the policy on Claude Platform. Most of it comes from having a second attempt. With Claude Opus 5.5 on the SWE-bench Pro subset, taking the failures of one `high` run and re-running them at `high` scored about the same, only for more money. The policy's value is the saving.